The developer of a meeting-notes app wants an existing Claude workspace pointed at the External Storage that the team just created. Her deploy pipeline holds a Console Admin API key, API keys have been allowed to perform sensitive actions, and the update still won't apply.

The Admin API request is this one, sent with `inference_data_privacy`:

```
POST https://api.anthropic.com/v1/organizations/workspaces/{workspace_id}
```

Setting a workspace's External Storage or human review is beyond a Console Admin API key even with **Allow API keys to perform sensitive actions** on, because such a key belongs to no user or service account. The limit also covers `POST /v1/organizations/workspaces` when it includes `inference_data_privacy`.

She should send the request with an access token that has the `org:admin` scope. If the pipeline accepts only API keys, a personal key or service account key scoped to the organization is the substitute.